**Q: I'm new to Claude Code and tired of approving shell commands one at a time. If they're already sandboxed, can they just run?**

Most of them can. Set `sandbox.autoAllowBashIfSandboxed` to `true`. It's a Boolean allowed in any settings file (user, project, local, or managed), and it puts the sandbox in auto-allow mode, where Claude Code runs most sandboxed Bash commands without a permission prompt.

```json
{
  "sandbox": {
    "enabled": true,
    "autoAllowBashIfSandboxed": true
  }
}
```

Some prompts remain. Commands that can't run in the sandbox still go through the regular permission flow. The `CLAUDE_CODE_SUBPROCESS_ENV_SCRUB` environment variable turns auto-allow off. And in Claude Code v2.1.345 and later, the setting doesn't approve commands in auto mode.